Auditing before reuse is the order `/claude-api build-eval` follows when a Claude app already has eval cases. The cases, runner and grader are all checked, and the outcome sets the path. An eval trusted by both the audit and the owner becomes the starting point with its grading kept. Sound inputs with unreliable grading are kept while the grading is rebuilt. An untrusted eval becomes one source among several. In every case the workflow still asks where realistic inputs could come from.